A procurement officer reviewing the Artemis security platform fills in a vendor comparison sheet. Two cells are still empty: does her company's data sit alongside other customers' data, and does it feed any model training?

Anthropic's case study on Artemis, the cybersecurity startup that built its platform on Claude, covers both. Every Artemis customer runs in a dedicated single-tenant environment, meaning an environment reserved for that one customer, and these environments are SOC2-compliant. Customer data is never shared across tenants. It is also never used to train models. She can fill the first cell with "dedicated single-tenant, SOC2-compliant, no cross-tenant sharing" and the second with "not used for training," noting the Artemis case study as where those statements come from.